Ben's local build assistant can open files, and he has shown it a list of skills with their paths. He now needs a few lines that tell the model when to open one and how to treat paths like `scripts/evaluate.py` inside it.

This is file-read activation in Agent Skills, where the model loads a skill with its ordinary file-read tool. The instruction block placed beside the skill catalog can read:

```
The following skills provide specialized instructions for specific tasks.
When a task matches a skill's description, use your file-read tool to load
the SKILL.md at the listed location before proceeding.
When a skill references relative paths, resolve them against the skill's
directory (the parent of SKILL.md) and use absolute paths in tool calls.
```

The block covers three behaviors: load `SKILL.md` on a description match, resolve relative paths against its parent directory, and pass absolute paths to tools.